Traffic from Anthropic into your network is encrypted with TLS until it reaches the proxy of a Claude Enterprise MCP tunnel. Past that point, look at the scheme of the Model Context Protocol (MCP) server's internal URL: `http://` means requests go from the proxy to the server without encryption. That internal URL, HTTP or HTTPS, is mapped to a name that you pick, and the mapping is called a route.